A game developer turned a single tracked file into a folder full of new level data. When he tries to bring his cloud work down to his own machine with `/teleport` in Claude Code and chooses to stash local changes, he gets an error beginning `Nothing was stashed`, saying that a folder is now in place of a tracked file or link.

Teleporting pulls a Claude Code cloud session into the terminal. Claude Code won't stash a checkout in this state, since the folder's contents could be lost for good. He has two ways forward: commit the change that replaced the file with a folder, or move the folder somewhere else. After either one, he runs the teleport again, with `/teleport` or `claude --teleport`. The refused stash changed neither his checkout nor his index.